Anyone in a community sports league can text its scheduling assistant, and the backend copies each text into the agent's session unchanged. The developer assumes that a stranger's "clear the fixtures files" will carry less weight than his own instructions.

In Claude Managed Agents (beta, header `managed-agents-2026-04-01`), it counts as his intent. The `auto` permission policy lets the server evaluate each call partly on your intent, and untrusted end-user input relayed in `user.message` events is counted as that intent. A member's text can therefore lead the server to allow a call.

The fix is to configure `always_ask` on every tool he would not let that member run without review. This Python `tools` entry holds `bash` for approval and leaves the rest on `auto`:

```python
{
    "type": "agent_toolset_20260401",
    "default_config": {"permission_policy": {"type": "auto"}},
    "configs": [{"name": "bash", "permission_policy": {"type": "always_ask"}}],
}
```